Two engineers at an architecture studio have related tasks. One wants a Claude assistant to reach the studio's materials catalog, whose vendor already publishes a server speaking the Model Context Protocol (MCP). The other is curious about writing the software that talks to such servers himself, for a desktop drafting helper.

They need different resources. For connecting to MCP servers, Claude Platform offers the MCP connector, which fits the first engineer's catalog task. For building one's own MCP client, the reference is the Model Context Protocol's own guide, "building an MCP client", at https://modelcontextprotocol.io/docs/develop/build-client.

The deciding question is whether the goal is to connect to an existing MCP server or to build the client. The first engineer starts with the MCP connector, and the second starts at modelcontextprotocol.io.